An IT administrator at a school district already has a script that manages the district's Claude organization, using a secret he created for that purpose. He now wants a second script that has Claude rewrite announcements in simpler language. Reusing the existing secret looks like the quickest route.

That plan won't work, because his existing secret is an Admin API key, and an Admin API key can't call Claude. This kind of key serves the APIs that manage and report on an organization, such as the Admin API and the Compliance API.

The rewriting script sends its requests to the Messages API. Of the two kinds of Claude API key, only the Developer API key works with Messages and the other APIs that call Claude, such as Files and Managed Agents. He creates a Developer API key for the new script and keeps the Admin API key for management work.